# Hosted or self-hosted: where Claude Tag domain entries take effect

Whether a Claude Tag domain entry does anything depends on the route that a request takes. A domain entry is an allow or block rule in a Bundle, set through the Claude Tag API (in beta, and limited to Claude Enterprise organizations). Entries act only on requests that travel through Agent Proxy.

## Environments that you host

Entries apply only if the environment's sessions send their requests through an Agent Proxy. That can be a self-hosted Agent Proxy that you run. If the sessions use no Agent Proxy, the Bundle's entries neither allow nor block their requests.

## Environments that Anthropic hosts

Agent Proxy enforces entries here, but some requests answer to a different control:

- **The environment's network access setting** governs pages that Claude opens with its fetch tool. The same setting governs plain HTTP requests and some package installs.
- **The repositories that Claude can use** govern Git operations and API requests on GitHub.
- **No network setting** governs web search, because the search runs on Anthropic's servers.

## What this means for a block entry

Consider a Bundle in an Anthropic-hosted environment with this entry:

```json
{
  "match": {"hosts": ["files.example.com"]},
  "action": {"type": "block"}
}
```

By default the entry covers every port, method and path on the host. It still has no say over the fetch tool or plain HTTP. If the environment allows `files.example.com`, those two routes can reach it. Closing them takes a second step: use an environment that doesn't allow the host, together with the block entry.